**"Possibly undefined" on `message.content` for beta messages. Since when?**

TypeScript, `@anthropic-ai/sdk` v1. This used to compile:

```typescript
const types =
  typeof message.content === "string" ? [] : message.content.map((block) => block.type);
```

**Answer:** `BetaMessageParam` is now a union by role, and its system member has optional `content`, so the union's `content` can be `undefined`. Test for an array:

```typescript
const types = Array.isArray(message.content) ? message.content.map((block) => block.type) : [];
```

The system type differs in other ways. Its `content` takes a string or text blocks, with `tool_addition` and `tool_removal` blocks added in `beta`, so an image block there won't compile. In `beta`, it is also the only role type with `clear_at` and `output_config`.